**One less entry on the rotation calendar**

Every quarter, Gareth spends an afternoon replacing the keys that his logistics firm has given to outside tools. Now the warehouse team wants Claude to reach the stock system from Slack, and he expects another line in his spreadsheet.

Claude Tag's Federated agent access avoids that. With a federated connection, Anthropic stores no long-lived credential for your systems. Each call carries a short-lived signed token, so there is no key of Gareth's for this connection to rotate or leak.

Keys do rotate on Anthropic's side: Anthropic rotates its own signing keys, the ones behind the signature on each identity token. The system that verifies tokens checks signatures against the public keys Anthropic publishes and follows them as they rotate. The console shows the signing-key location with a copy button.